If an application shows no sandbox output after its code execution tool was upgraded from `code_execution_20250522` to a current version, the block type that its parser matches on is worth checking. The Claude API now reports results through response types for Bash commands and file operations, namely `bash_code_execution_result` and `text_editor_code_execution_*_result`. It has stopped sending the earlier Python result blocks, whose type was `code_execution_result`.